**Q: I assumed stricter is always better, so my Agent Skill eval checks that the output uses exactly the phrase 'Total Revenue: $X'. Anything wrong with that?**

That assertion is too brittle. An assertion is a pass/fail statement about the skill's output, and one that demands an exact phrase will fail a correct output that happens to word the result differently.

The opposite mistake is being too vague. "The output is good" gives the grader nothing to evaluate, so it can't be graded. Both are weak assertions for Agent Skill evals.

Aim between them with statements that are specific but tolerate different wording. "The chart title or caption mentions revenue" and "The report includes at least 3 recommendations" are both checkable without fixing the exact text.